**Q: Our server deliberately accepts some messages out of order because certain clients in the field don't follow the spec. How would the Claude Security plugin's Early Reachability Audit handle that?**

The audit anticipates this case and notes that compatibility with non-conforming peers is common. It compares the message ordering the code implements against the required ordering, and it classifies items by intent: reachable early on purpose, by accident, or unknown. Claude is told to pause and ask you when two things are true together. First, the implemented ordering diverges from the written definition in a way that looks deliberate. Second, the intent classification hinges on evidence the code does not show. If the reason for your server's leniency isn't visible in the code, expect a question rather than an assumed classification.